**What code modernization means**

Anthropic's guide "The Code Modernization Playbook" treats modernization as a change in how business logic lives within an organization's infrastructure. Discarding decades of refined logic is not the goal; the guide calls that wasteful and risky. It also separates modernization from "lift-and-shift" migrations, which promise quick wins but, in its account, only move existing problems to a new location at a not insubstantial cost.

Teams that modernize successfully, the playbook says, tend to concentrate on three interconnected changes, which it calls pillars.

The first, *architecture transformation*, concerns how systems are structured. Monolithic, on-prem structures give way to microservices and cloud-native patterns, so that components can be scaled and deployed independently. A team can then update a customer-facing feature without putting core transaction processing at risk, and it can work autonomously, free of the coordination overhead that a monolith demands.

The second, *technology stack modernization*, concerns which technologies power the systems. Outdated languages and frameworks are replaced with alternatives that support current development practices and attract top talent. The playbook attributes the performance gains of modern runtimes to garbage collection, just-in-time compilation and hardware optimization. It adds that security vulnerabilities decrease significantly with actively maintained technologies, since these receive regular updates and patches.

The third, *development practice evolution*, concerns how people work with the systems. Waterfall methodologies are replaced by continuous integration and continuous deployment (CI/CD) pipelines with automated testing that catches issues before production. Releases that once came monthly or quarterly become multiple deployments per day, and the tests check performance, security and compliance requirements along with functionality.